**Q: In most agent setups I've built, the big model plans and a smaller one executes. Box does the same, right?**

No, Box flips that common pattern. In the Box Agent, Box's AI agent, Sonnet typically does the orchestration (interpreting the request, searching Box for source files and assembling context), while file generation often goes to the more capable Opus model. Anthropic's Box case study, which doesn't give version numbers for these Claude models, says the arrangement matches where the difficulty sits. Orchestrating over Box content is well-bounded, whereas producing a document that looks right demands more from the model.